A bike-share operator wants a database table recording every model step taken by its fleet rebalancing agent, and the developer needs to decide on columns, including one saying which model gave strategic input.

With the advisor tool on Claude Platform (beta, header `advisor-tool-2026-03-01`), a faster executor model calls a stronger advisor model mid-response, and `usage.iterations[]` lists each step. Every entry carries five fields: `type`, `input_tokens`, `cache_read_input_tokens`, `cache_creation_input_tokens` and `output_tokens`. An entry of type `advisor_message` adds a `model` field naming the advisor:

```json
{
  "type": "advisor_message",
  "model": "claude-opus-5-6",
  "input_tokens": 823,
  "cache_read_input_tokens": 0,
  "cache_creation_input_tokens": 0,
  "output_tokens": 1612
}
```

Five columns plus a model column filled from advisor rows will hold the data. Executor steps appear with `type: "message"`.